**Getting Claude to begin sign-in on an unauthenticated request**

When Claude calls an OAuth-protected remote MCP server without credentials, the reply has to tell it where to read about the authorization server. Putting that information on a successful `200` reply achieves nothing, since Claude ignores the authentication header there. What works is an unauthorized status plus a `WWW-Authenticate` header holding the URL of the server's protected resource metadata (RFC 9728):

```http
HTTP/1.1 401 Unauthorized
WWW-Authenticate: Bearer resource_metadata="https://mcp.example.com/.well-known/oauth-protected-resource"
```

That URL value is the `resource_metadata` pointer, and it must arrive on a `401`.